**Microsoft Foundry: which header carries the key when listing files?**

*I copied the `Authorization: Bearer` header from my Claude API script for our Microsoft Foundry resource. Is that what the Foundry request uses?*

The List Files request on Microsoft Foundry passes the key in an `api-key` header instead. The hostname is built from your Foundry resource name, and the path gains an `/anthropic` prefix before `/v1/files`:

```bash
curl https://$ANTHROPIC_FOUNDRY_RESOURCE.services.ai.azure.com/anthropic/v1/files \
    -H 'anthropic-version: 2026-10-21' \
    -H "api-key: $ANTHROPIC_FOUNDRY_API_KEY"
```

Set `ANTHROPIC_FOUNDRY_RESOURCE` to the resource and `ANTHROPIC_FOUNDRY_API_KEY` to its key before running it. The `anthropic-version: 2026-10-21` header is the same one used in the direct Claude API call.